A seasonal tour operator paused its Claude Enterprise session export job for six weeks over the winter. On restart, the job tries to ask for all cloud sessions active since its last successful run.

That starting point is too old. When polling the Compliance API's remote session list, `GET /v1/compliance/apps/sessions/remote`, with `order_by=updated_at`, the first page's `updated_at.gte` or `updated_at.gt` must be within the last 30 days. These parameters set the time from which session activity is listed.

After a longer break, list every session once in the default order, `order_by=created_at`, following `next_page` until it is `null`. That listing counts as a run, complete once its transcripts are fetched. Polling then resumes with `updated_at.gte` about 2 hours before that run's start.

The job can check this at startup: it computes the start time and, if that is more than 30 days old, performs the full listing first.